**Q: New to prompt caching on the Claude API. My coding agent has fixed instructions up front and a history that grows every turn. What setup is least likely to go wrong?**

Combine the two mechanisms, one for each part of the request. Put a single explicit breakpoint (a `cache_control` marker) on the static prefix, which is your fixed instructions. Then enable top-level automatic caching to handle the tail, the history that lengthens as the agent works. That pairing is the robust shape for agent loops. Relying on automatic caching by itself is riskier than it looks: it only amortizes within one conversation, and in some cases it is a pure surcharge, adding cost with no saving in return.